Students in a live coding class watch a Claude-powered explainer type out its answers word by word, and they lose the thread of the lesson while waiting. The developer's optimization list has shorter outputs near the bottom, filed as a minor billing tweak.

In a latency-bound product, one where response time is the limiting concern, that item moves up. Output tokens are a latency lever as well as a cost lever on the Claude API, and streamed tokens are directly perceived latency: the student sits through them as they arrive.

The developer should raise the priority of prompting for fewer output tokens and measure the result on the explainer's eval. If the method is a brevity cap, a limit on reply length, it trades against reply quality, so the change in median reply length belongs in the report next to the cost saving.